**Finding `Task` in older Claude Agent SDK code**

A Python project written before claude-agent-sdk 0.2 may enable subagent delegation with a tool called `Task`. That reference remains valid, because the Claude Agent SDK continues to accept the earlier name. What changed in version 0.2 is the label: the tool through which a main agent hands specialized work to subagents is now the Agent tool. A developer comparing an older project that mentions `Task` with a newer one that puts `"Agent"` in `allowed_tools` is looking at the same delegation capability under its previous and present names.